Asked to fix one date format in a hotel's booking code, a coding agent could stop there or go on to tidy neighbouring files. The hotel's developer wants to control how far it goes, and the team uses several Claude models.

Task scope, meaning how much the model takes on in response to a request, is a topic in several of Anthropic's model-specific prompting guides, each with its own label:

- Claude Sonnet 5.6: unrequested changes
- Claude Sonnet 5.5: initiative and scope
- Claude Opus 5: task scope and over-verification
- Claude Fable 5.2 (also Claude Mythos 5.2): approvals, code ownership and caution that builds up

The developer matches each agent to its model's guide. For an agent on Claude Sonnet 5.6 he reads about unrequested changes. For one on Claude Fable 5.2 that edits code belonging to other teams, approvals and code ownership are the closest topics.